**Q: When a Claude model rejects one of Anthropic's built-in tool types, how can I tell which types it would accept?**

Read the rest of the error message. Whenever you send an Anthropic-defined tool type that the model doesn't support, the Claude API returns a 400 `invalid_request_error` saying the model `does not support tool types`, and it lists the accepted types after `Did you mean one of`.

The message is the same for every Anthropic-defined tool type, with computer use being just one case. For instance, Claude Opus 5.5 on the Claude API begins its reply to an unsupported computer use version like this:

```text
'claude-opus-5-5' does not support tool types: computer_20251124.
```

Log the full message rather than the status code alone, and pick a type from that list.